**Q: I maintain another legal plugin. What should it say when it passes along a community skill suggestion from legal-builder-hub?**

The related-skills-surfacer skill in the legal-builder-hub plugin, from Anthropic's claude-for-legal repository, describes a light check that other plugins can include at the end of a task. It gives this wording:

> "The legal-builder-hub found a community skill that might help with this kind of thing: [name] — [one-line]. Want to take a look?"

The message credits the legal-builder-hub, names the community skill, adds a one-line description, and asks whether the user wants to look at it. Other plugins can include this check, and its place is after the task is finished rather than partway through.